**Q: Total beginner here. I don't even have an API key yet. Where in Anthropic's training material should I start?**

Begin with "Accessing Claude with the API", the first section of the Claude Academy course "Building with the Claude API" at academy.claude.com. Your immediate problem has its own lesson, "Getting an API key", which comes second, right after "Accessing the API". The section then continues with lessons on making a request, multi-turn conversations, system prompts, temperature, response streaming and structured data. That makes eight lessons, followed by a quiz on accessing Claude with the API.